A contributor who wants to try out an SDK feature or a reference implementation related to Model Context Protocol (MCP) tool annotations may explore it in the experimental repository github.com/modelcontextprotocol/experimental-ext-tool-annotations. Exploration there does not make implementation the main job of the group associated with the repository. That group is the MCP Tool Annotations Interest Group, whose charter puts building such features outside its primary purpose.